# Worked example: counting rate-limit use with server-side fallback

Server-side fallback, in beta on the Claude API and Claude Models on Google Cloud (Anthropic managed) under `server-side-fallback-2026-07-01`, retries a refused request on another model. Here an application requests `claude-fable-5` and lists `claude-opus-4-8` in `fallbacks`.

**Request 1: a handover.** `claude-fable-5` declines and `claude-opus-4-8` answers. Two attempts ran, and each counts against the limits of its own model. The declined attempt counts too.

**Request 2: the same conversation, 20 minutes later.** It sets `fallbacks`, comes from the same workspace, names `claude-fable-5` again, and opens with identical `system`, `tools` and messages. Those conditions allow sticky routing, which sends a conversation straight to the fallback model that answered it. If sticky routing serves the turn, `claude-opus-4-8` runs with the settings of its `fallbacks` entry. `claude-fable-5` doesn't run and isn't billed, and only the limits of `claude-opus-4-8` are drawn on. The routing then lasts about 1 hour from this request.

**Request 3: a new conversation at a busy moment.** `claude-fable-5` declines, and a rate limit blocks `claude-opus-4-8`. The blocked attempt consumes no tokens and counts as one request. The caller doesn't see the 429 error, and a 529 from an overloaded fallback model would be withheld as well. The response is the refusal from `claude-fable-5`, with `stop_details.recommended_model` naming `claude-opus-4-8`.

That field would be `null` if the block came from a workspace rate limit of 0. It is also `null` for an excluded category, a category with no default-routing model, a tool-use block open in a stream, or a declined compaction summary.

**Request 4: a failure after the start.** The `claude-opus-4-8` attempt begins and then hits a server error. The caller receives this error, exactly as with a direct request.